## Code review: beta handling in a gateway for Claude Code

The gateway under review accepts the Anthropic Messages format from Claude Code and routes to either the Claude API or Amazon Bedrock InvokeModel. This Python function prepares each request:

```python
def prepare(headers, body, upstream):
    headers.pop("anthropic-beta", None)
    if upstream == "bedrock":
        body.pop("safeguards", None)
    return headers, body
```

**Dropping `anthropic-beta` discards capability values.** Clients in this format send the full set of values unless the developer sets `CLAUDE_CODE_DISABLE_EXPERIMENTAL_BETAS`. The smaller subset that Amazon Bedrock and Google Cloud's Agent Platform accept comes from clients using those providers' formats or Claude apps gateway sign-in.

**The one-hour prompt cache needs the header.** When a developer opts in to the one-hour cache TTL in this format, Claude Code sets the `ttl` field in `cache_control` and adds an `extended-cache-ttl` value to `anthropic-beta`, which the gateway must forward. The other two connection methods use `ttl` with no beta value.

**The Bedrock branch doesn't request auto mode's review.** To ask for the server-side classifier review on InvokeModel, the values Bedrock accepts, including the review's value, move into the `anthropic_beta` body field as an array, and `safeguards` stays in the body.

```python
def prepare(headers, body, upstream, bedrock_accepted):
    if upstream == "bedrock":
        raw = headers.pop("anthropic-beta", "")
        values = [v.strip() for v in raw.split(",")]
        body["anthropic_beta"] = [v for v in values if v in bedrock_accepted]
    return headers, body
```

Here `bedrock_accepted` is the gateway's own list, and it must contain the review's value.

**Check the Bedrock target.** The review works through the InvokeModel API or the Mantle endpoint. It isn't supported through the Converse API.